At a veterinary supply company, an Owner uploads the new stock-checking add-on for Claude Desktop and sees the confirmation. Sales reps then say they can't install it. Last spring, an earlier upload was available in the directory with no extra work.

The difference is the allowlist, which the company has since turned on. On Team and Enterprise plans, the allowlist limits which desktop extensions (local MCP servers packaged as `.mcpb` files) members can install. While it is off, members can find an uploaded extension in the directory. While it is on, the uploaded extension must be added to it. In **Organization settings > Connectors**, the Owner opens the three-dot menu on the extension's row, selects **See details**, and then selects **Add to your team**. Claude shows **Extension added to allowlist.**, and the reps can install it from the directory.